On Monday a senior estimator approved bidding on a two-line inquiry. On Thursday the customer's answer turns the recommendation for line 2 from bid to no-bid. He asks whether Monday's approval still stands.

It does not, under the `rfq-to-quote` skill in the Claude for Manufacturing plugin. Claude is told to say that the recommendation flipped and why, since one that silently reverses is worse than either version. His earlier yes at Gate 2, the bid/no-bid confirmation, lapses because it covered the recommendation recorded in `bid_decision_basis`, not the new one. The decision, and the changed line's decision, return to `draft`. The field `bid_decision_reset` is set to what changed, and Gate 2 is asked again with the change named. A line is never quoted on a yes given before it flipped.